`betas` and `max_items` are two optional arguments of the `anthropic_beta_plugin_marketplaces` data source in the Anthropic Terraform provider. `betas` is a list of strings whose values are sent in the `anthropic-beta` header, in addition to the `betas` set on the provider. `max_items` is a number giving the maximum count of items to fetch. Leaving `max_items` unset, or setting it to 0, fetches all items, so this line places no limit on the results:

```hcl
max_items = 0
```